Not every read from the Skills API on Claude Platform has to be a list. If code wants exactly one object back, the choice depends on what that object is. For a skill such as `skill_abc123`, it sends `GET /v1/skills/{id}` with the ID filled in, the operation named Get Skill. For one version of the same skill, it supplies the version too and sends `GET /v1/skills/{id}/versions/{version}`, the operation named Get Version.